Reading a domain's records relies on `list_dns_records`, `list_dnssec_records` and `list_glue_records`, while nameservers and URL forwarding are read with `get_nameservers` and `list_url_forwards`. Transfers are covered by `list_transfers` and `get_transfer_status`, the SSL bundle by `get_ssl_bundle`, and contacts by `get_contacts`. All nine tools belong to the official Porkbun MCP server in the Claude marketplace.